**Two setups that look alike but configure workflows differently**

Consider two Claude Managed Agents (beta) designs that each handle one item per request. In the first, a lone Q&A agent spawns copies of itself to read the files behind a question. In the second, a developer has chosen a lead agent with a researcher and a test writer as specialists. Only the first turns dynamic workflows off with `workflows: {"type": "disabled"}`, and it leaves them on if the question spans hundreds of documents. The second counts as a team, so workflows remain enabled regardless of its one-item pace.